A developer who wants an automated review to appear on the pull request itself has to ask for that explicitly, because terminal output is the default in Anthropic's Code Review Plugin. The two invocations look like this:

```bash
# On a PR branch, run locally (outputs to terminal):
/code-review

# Post review as PR comment:
/code-review --comment
```

The `--comment` flag is what turns the local result of the `/code-review` command into a posted pull request comment.